**Deciding whether UpHome Control fits your work**

UpHome Control is a Claude marketplace plugin for asking questions about property managed in UpHome Admin. The questions below help settle whether it suits a given need.

*Are you an UpHome customer in the European Union?* The listing names that group as the plugin's audience. It is built around the buildings, apartments and controllers that such a customer already manages in UpHome Admin.

*Do you want answers, or do you want to make changes?* The plugin is read-only. Asking Claude about a controller falls within its scope, while changing that controller's settings falls outside it.

*Does your question concern something the plugin covers?* The plugin includes a skill, meaning written guidance for Claude, called "control". It describes how to use the UpHome Control connector, the plugin's link to the UpHome service, to answer questions about six kinds of things: projects, buildings, apartments, controllers, heating zones and meters. A question about a building's meters or an apartment's heating zones is on that list. The same skill also explains how to connect the connector, which matters when setting the plugin up.

*Do you need a regular summary?* The /project-health command produces a weekly health report. Each report covers one UpHome project, so the command suits a manager who wants to review a single project's state for the week.